**Hard cutoffs feel brutal. Could I skip them and rely on gentle nudges, like a task budget and a visible timer, for my Claude agent?**

Nudges alone leave a gap. A task budget and a visible timer are signals, counts the model can see and pace itself to, with nothing enforcing them. A signal alone doesn't hold when a call stalls. Cutoffs such as `max_tokens`, a call cap or a task timeout are stops, enforced by your code or the Claude API and unseen by the model, and a stop alone ends the task with no answer. Pairing them works best: the signal gives Claude the chance to finish with an answer, and the stop bounds the task regardless. Check the pair on your eval, since pressure to finish can cost quality.